# Questions and answers: `.with_raw_response` on `anthropic` Python SDK 1.x

**What object comes back from a `.with_raw_response` call now?**

A call made through the `.with_raw_response` accessor returns a raw response object that carries the headers, the status code and the body. In 0.x that object was a `LegacyAPIResponse` on sync and async clients alike. In 1.x a sync client returns `APIResponse` and an async client returns `AsyncAPIResponse`.

**Are those classes new?**

No. `.with_streaming_response` returned them already in 0.x, which is why code built on `.with_streaming_response` passes through the upgrade without edits.

**Why does `raw.parse()` no longer give me a message on `AsyncAnthropic`?**

On `AsyncAnthropic` and the other `Async*` platform clients, the four methods that read the body (`parse()`, `json()`, `text()` and `read()`) are coroutines in 1.x. This breaks 0.x code: `raw.parse()` has to become `await raw.parse()`. On a sync client, `raw.parse()` is written as it was before.

**Should I also await `raw.status_code` or `raw.headers`?**

Never. `.headers`, `.status_code`, `.url`, `.request_id`, `.retries_taken`, `.http_response` and `.elapsed` are plain attributes that kept their 0.x behavior, on `AsyncAPIResponse` as well as on `APIResponse`.

**How do I get the body as JSON, or piece by piece?**

Both classes offer `json()` and three iterators, `iter_bytes()`, `iter_text()` and `iter_lines()`, on the response itself:

```python
# sync client
data = r.json()

# async client
data = await r.json()
```

An async client iterates with `async for chunk in r.iter_bytes():`.

**My 0.x code calls `r.http_response.json()`. Must I rewrite it?**

It can stay. In 0.x, `r.http_response` was the only route to `json()` and the iterators, and that route still works in 1.x.